**We want to give each internal team its own Anthropic organization webhook endpoint. How many can one organization have?**

Plan for 32. That is the most organization webhook endpoints a single organization on the Claude API can hold, and the count includes endpoints whose `state` is `disabled`. Thirty enabled endpoints plus two disabled ones already fill the quota.

An organization webhook endpoint (a beta feature, managed with the Admin API under `/v1/organizations/webhooks`) is a URL where Anthropic sends events about your organization. One endpoint can list several event types in `enabled_events`, so teams that care about related events, such as `external_key.failed` and `external_storage.failed`, can share one. Count your disabled endpoints too, including any that Anthropic disabled automatically, before you add more.